The legal summarization guide belongs to Anthropic's set of five production guides to common use cases on Claude Platform. Its subject is using Claude to summarize legal documents. Summarizing serves two goals in this guide: extracting the key information from the documents and expediting research.